An open-source maintainer, Henrik, keeps one Claude Code session running for weeks with a daily prompt that summarizes new issues. About a month in, the summaries stop and the job is gone from his task list.

A recurring session-scoped scheduled task in Claude Code expires 30 days after it is created. If the session is still running at that point, the task runs one last time and then deletes itself. Tasks created before Claude Code v2.1.330 have a 7-day limit instead.

Henrik has two ways forward. He can cancel the task and create it again before it expires, for instance by telling Claude `cancel the issue summary job` and then scheduling it anew. He can also move the work to a cloud scheduled task or a Desktop scheduled task, neither of which requires an open session.